**Q: I'm hesitant about Claude user profiles. Do I have to hand Anthropic my customers' names and details to create them?**

You don't. A platform building on Claude can create and use user profiles without sharing any identifying information about its end customers. Each profile receives an opaque ID from Anthropic, and no customer details are contained in that ID. It simply marks which requests belong to which end customer.

One firm restriction covers what you put in a profile yourself: never include protected health information (PHI). The user profiles API is not a HIPAA-eligible service, so PHI has to stay out of user profiles.